A developer at a language school kept getting reports that the participant grid in their Windows classroom app went wrong when a student's connection dropped and returned, or when a teacher plugged in a headset mid-lesson.

The Zoom plugin's Video SDK Windows preflight runbook, found in anthropics/knowledge-work-plugins, has three checks for event and state handling in a Zoom Video SDK app. Participant state should be keyed by user/session IDs. Subscribe and unsubscribe transitions should be reconciled for video, audio and share streams. Reconnect and device-change events should be treated "as first-class state transitions."

Both complaints fall under the third check: the returning student is a reconnect event and the headset is a device change. The developer should confirm the app handles each as a real change of state, then review how the grid identifies participants and tracks stream subscriptions.